**If I never fill in the model list for Claude Desktop on Bedrock, do my users end up with an empty picker?**

Not if model discovery is available to you. When `inferenceModels`, the key that lists the picker's models, is unset in Claude Desktop on third-party (3P), and your provider and credential kind support model discovery, Claude Desktop fills the picker from the provider's model list at launch.

Unless you set a default model, the first discovered model becomes the default on Amazon Bedrock. That rule covers every provider other than the Claude API, Claude Platform on AWS, and Claude Models on Google Cloud (Anthropic managed). On those three, the default is Claude Code's default model.